**Q: Am I right that thinking and tool calls in Claude Code are billed like any other output?**

Yes. Lydia Hallie's July 7, 2026 article sorts the tokens Claude generates during a Claude Code task into three categories. Thinking is the reasoning streamed before and between actions. Tool calls are structured blocks naming a tool like Read or Edit and its arguments, which Claude Code parses and executes. Text to you covers the plan, progress updates and the summary at the end. All three are ordinary output tokens from the same loop, billed at the same rate. Thinking tokens also stay in context for the rest of that turn.